**Q: I heard agents in Claude Managed Agents are immutable. Does that mean building a whole new agent just to tell it to always write tests?**

No. Immutability applies to each version of the agent, so you update the existing agent and the change lands in a new version. In the PHP SDK, pass the agent ID, the version, and the new system prompt:

```php
$updatedAgent = $client->beta->agents->update(
    $agent->id,
    version: $agent->version,
    system: 'You are a helpful coding agent. Always write tests.',
);
echo "New version: {$updatedAgent->version}\n";
```

The ID is a positional argument, while `version:` and `system:` are named. Read the newly created version from `$updatedAgent->version`. The version you started from is left unchanged by the update.